Keeping the agent's workspace across container restarts in Anthropic's re:Invent 2025 demo is the task of an EFS file system. Docker images go to ECR, the GitHub token and other secrets go to Secrets Manager, and logs go to a CloudWatch group under `/aws/bedrock-agentcore/runtimes/`. One S3 bucket and one CloudFront distribution serve screenshots, while a second pair serves the generated app's preview. IAM roles cover the container (`claude-code-agentcore-role`) and GitHub Actions (OIDC). The riv2025-long-horizon-coding-agent-demo repository defines all of this in `infrastructure/lib/claude-code-stack.ts` as the CDK stack `claude-code-reinvent`.